Whenever a customer types an impossible date, a moving company's quote assistant exits with a stack trace and the chat is lost. The developer wrote the tool loop on the Claude API by hand and lets backend exceptions escape it.

Failures like a malformed date, or an event refused for too many attendees, are normal, and the program should survive them. The loop should catch the error and send its message back in a `tool_result` block, the block that answers a tool call, with `is_error: true`:

```json
{
  "type": "tool_result",
  "tool_use_id": "<id from the tool_use block>",
  "content": "Invalid date: 2026-02-31",
  "is_error": true
}
```

The model, here `claude-opus-5-6`, reads the error and has three paths open: retry the call with corrected input, ask the customer for clarification, or explain the limitation.